**A filter that the kiosk team didn't need to build**

The designers of a no-code tool for museum kiosks want tidy status lines from their Claude Opus 5.6 coding agent. An engineer hears that longer status updates travel in `thinking` blocks and assumes that showing them would fill the screen with the model's step-by-step reasoning. He starts sketching a filter to strip it out.

The Claude API has a display setting that removes the need for that filter:

```json
"thinking": {"type": "adaptive", "display": "updates"}
```

It is sent with the `thinking-display-updates-2026-08-18` beta. Under this setting, each progress-update `thinking` block, the kind Claude Opus 5.6 uses for updates longer than a sentence or two, holds a summary of that update. The model's reasoning remains hidden. The tool can therefore show each `thinking` block that has text, next to the ordinary `text` blocks.